A math tutoring app was written for an earlier Claude model, and its code sets by hand how many tokens the model may spend reasoning. The developer is moving to Claude Sonnet 5.6 and looks for the equivalent dial.

The old approach is extended thinking, the manual `budget_tokens` mode of earlier models. Claude Sonnet 5.6 uses adaptive thinking, in which the model itself decides how much to think. On this model adaptive thinking is always on, so the app has nothing to switch on.

The control that remains with the developer is the effort parameter, which steers how deep the thinking goes. If a request on the Claude API leaves effort unset, Claude Sonnet 5.6 uses `medium`. The tutoring app can begin with that default and adjust effort when the depth of reasoning does not suit its exercises.